Process engineers at a chip fab use Claude to summarize tool logs, and their admin wants to experiment with having the company's own staff, instead of Anthropic's, handle review in one workspace. The plan is to flip the setting, see how it goes, and restore everything later.

The setting is Anthropic Human Review. Accepting the terms for Enterprise Frontier Safeguards (EFS), which is in beta, enables an Organization Admin to turn it off.

One consequence won't roll back. On Claude Platform or Claude Models on Google Cloud (Anthropic managed), turning off Anthropic Human Review for a workspace turns on Access Transparency for that workspace. Access Transparency records Anthropic personnel access to the data it covers, and it can't be turned off once it's on. The admin should choose the workspace with that in mind. In a workspace with EFS turned on, Anthropic Human Review is always off, and the organization reviews Safety Cases itself.